# Drafting Checklist: A Handbook Policy Under /policy-drafting

This checklist restates the writing standards that the `policy-drafting` skill, from the employment-legal plugin in Anthropic's anthropics/claude-for-legal repository, sets for Claude.

**Core policy, the single text that applies everywhere**

- Purpose is one sentence explaining why the policy exists.
- Scope identifies who is covered.
- The rule states what is required, permitted or prohibited.
- Process explains how to request, who approves and what happens if.
- Questions tells employees whom to ask.

**Language**

- An employee can understand the text without a lawyer.
- "Heretofore," "notwithstanding" and nested exceptions are absent, since the skill is writing a handbook policy and not a contract.

**Cross-check, the last workflow step**

- The draft has been compared with the existing handbook for conflicts.
- Its promises have been tested against what the company intends to deliver, because, in the skill's words, "courts hold employers to handbook promises."
- The risk of inadvertently creating a contract has been considered. Some states treat handbook policies as contractual, so the standard "this is not a contract" language is included if the handbook does not already have it.

**Assembly**

- The Core Policy comes first and the State Supplements follow.
- Internal Drafting Notes close the document and are removed before handbook insertion.
- Those notes record which states were checked in the jurisdictional scan and which have variance, any conflicts with the existing handbook, any state where the law is currently shifting, and a review cadence, either annual or tied to a given event.